A water utility's assistant runs a pipe network pressure model that prints a status line per district. By the time the application can send anything, three lines have piled up: two progress notes and a completion notice. Should they become three blocks?

Async tools on the Claude API allow one result for each call in a message. After the call's first running result, further outputs are late results, and several waiting ones are joined into a single `tool_result` block. Text gets a line break between outputs, and the block takes the `status` of the newest:

```json
{
  "type": "tool_result",
  "tool_use_id": "toolu_01",
  "content": "North district modeled.\nSouth district modeled.\nModel finished.",
  "status": "completed"
}
```

Had the newest output been a progress note, `status` would be `running`. One join is off limits: a late output isn't merged into the call's first running result.